**What's the setup if users must see status reports while other async jobs are pending?**

Give Claude a tool that sends the user a message. With async tools on the Claude Messages API, Claude can report on one call and then call `wait` for another, and on some models that text returns as an empty `thinking` block at the default `thinking.display`. Two steps set up the tool:

- Declare it in `tools` on the first request, as you do with the wait tool.
- In the system prompt, tell Claude to use it for such reports and to reply in ordinary text when no call is running.

Anthropic's sample is a `send_to_user` tool, which isn't specific to one model. The tool makes delivery more likely, but Claude can still write text and then call `wait`.